The DCF command in the financial-analysis plugin of Anthropic's anthropics/financial-services repository ends with three deliverables. The first is a comps analysis spreadsheet (.xlsx) holding peer trading multiples. The second is the discounted cash flow model (.xlsx), containing Bear/Base/Bull scenarios, sensitivity tables such as WACC vs terminal growth, and a valuation summary with implied upside or downside. The third is a summary that explains the key valuation drivers, how the comps informed the analysis, and the risks and sensitivities to watch.